New text, a new name, or both at the same time: a single host-side method covers each of these edits to a file in a Claude Managed Agents memory store (public beta, a collection of text documents kept across sessions). Supplying `content` rewrites the memory, supplying `path` renames it, and supplying the two arguments together does both in one request. That method is `client.beta.memory_stores.memories.update` in the Python SDK, which takes the `mem_...` ID first and the store as `memory_store_id`. A rename onto an occupied path is refused with `409` (`memory_path_conflict_error`).